# After `terraform apply` finishes: a checklist

You have applied `customer-bucket-setup-gcs.tf`, and a Google Cloud Storage bucket now exists for customer-owned storage, the Enterprise Frontier Safeguards (beta) feature that keeps a workspace's Sealed Safety Data in your own cloud account. Four tasks remain, and the order of the first two matters.

**1. Copy the apply command while it is still visible.** The Claude Console displays your `terraform apply` command only until setup is confirmed. Once **Test setup** passes, or once the bucket is activated through the Admin API, it isn't shown again. Save it, and keep the entire Terraform folder rather than the `.tf` file alone.

**2. Let 10 minutes pass, then confirm the setup.** The grants need that long after the apply to take effect. In the Claude Console, click **Test setup** and wait until it reports **Ready**. With the Admin API, activate the bucket instead.

**3. Tell colleagues where they may write.** Inside the bucket is a folder named after your Anthropic organization ID. Nobody should add, change, move or delete objects in it. One exception exists: your team's response files, which belong under `review-responses/` within that folder. A test upload placed elsewhere in the folder breaks the rule, and so does tidying objects into new subfolders.

**4. Tell administrators which switches stay off.** Five Cloud Storage features must never be turned on for this bucket:

- soft delete
- a retention policy
- object retention
- a default hold
- Requester Pays

Enabling any of them changes what the file set up, which risks losing data or ending Anthropic's access to the bucket.